Visitors holding a botanical garden's audio guide ask about a plant and wait for the spoken reply. The backend streams Claude's response with extended thinking turned on, so reasoning text arrives in thinking blocks, and a filter throws it all away before speech synthesis.

That text does not have to be streamed at all. On March 16, 2026, extended thinking on the Claude API gained the `display` field, which let developers omit thinking content from responses for faster streaming. The setting is:

```
thinking.display: "omitted"
```

With it, thinking blocks arrived with an empty `thinking` field and their `signature` preserved. The benefit was speed, and it was not a discount: billing was unchanged when the thinking content was omitted. The garden's developer should expect faster streaming and plan the same budget as before.